**Tracing agent lineage in Claude Code requests**

Three cases arise on a `claude_code.llm_request` span in Claude Code's beta traces. A request from the main session has no agent identifiers at all. A request from a subagent or teammate launched directly by the main session names only the requester. A request from an agent that another agent spawned names both the requester and its spawner. The requester is recorded in `agent_id`, and the spawning agent in `parent_agent_id`.